**Setup file lifecycle rules and file expiry**

The setup file for Enterprise Frontier Safeguards (EFS, beta) customer-owned storage includes lifecycle rules, and on Claude Platform these rules expire Transcripts, Safety Case files, and your team's responses. Each expires after the number of days set for it. The affected prefixes are `transcripts/`, `review-cases/`, `review-summaries/`, `review-notices/`, and `review-responses/`, so the responses that your team wrote expire as well.